An MCP (Model Context Protocol) server that connects Claude to an API makes that API usable in three places. Claude can use it in chat, Claude can use it in Claude Code, and Claude can use it in apps that you build with the Claude API. The API behind the server can be any one that you have access to.